The AI-powered content generation and marketing optimization pilot in Anthropic's Enterprise AI Transformation Guide for Retail has systems generate and optimize content at scale. Outputs include product descriptions for e-commerce catalogs, category landing pages optimized for SEO (search engine optimization), email marketing campaigns and subject line variations, social media posts, and product variant descriptions for every color/size combination. Human review occurs before any of it is published.